Citing an uploaded document, without putting its contents in the request, takes the `id` that the Files API returned when the file was uploaded. The Claude Messages API accepts that value as `file_id` inside a source of type `file`. The same block shape serves a PDF and a plain text file, and citations are turned on in the block itself. Written as a Python SDK content block:

```python
document_block = {
    "type": "document",
    "source": {"type": "file", "file_id": file_id},
    "title": "Quarterly Report",
    "citations": {"enabled": True},
}
```

This block goes in a user message's `content` list next to a `text` block with the question.